**Q: Honestly, I spent months getting another chatbot to understand how I work, and I dread redoing that. How long does Claude's import take, and is it meant for someone like me?**

You are the person Anthropic has in mind. Its pitch for Claude's memory import addresses people who have spent months teaching another AI how they work, and argues that this context shouldn't vanish just because they want to try something new. On timing, Anthropic's claim is that you can "import what matters in under a minute." The stated goal is that, with your context brought over, your first conversation with Claude "feels like your hundredth." The process itself is short: paste a provided prompt into your current AI, then paste the results into Claude's memory settings.